Reach for server-side compaction when conversations on the Claude API come near the context window limit on a regular basis. It is the primary context management strategy for long-running conversations and agentic workflows. Two conditions apply: the feature is in beta, and it is available for Claude 4.6 and later models plus Claude Mythos Preview. More specialized needs, such as clearing old tool results, are covered by a separate feature called context editing.